An engineering director learns that a departed developer's new product contains familiar-looking code, and he wants to know what to gather before in-house counsel runs a first analysis. The common intake of the `infringement-triage` skill, from the ip-legal plugin in Anthropic's claude-for-legal repository, gives him the list. It applies to all modes and asks four things:

1. **Posture.** Is the company the potentially senior party, whose rights are being taken, or the potentially accused party?
2. **Jurisdiction.** Which country, circuit or court? US federal is the default if none is specified, with a flag if foreign law may apply.
3. **Timing.** Is a statute of limitations or laches clock running?
4. **Exhibits.** What evidence exists, such as a screenshot, URL, packaging photo, code excerpt or ex-employee contract?

The skill tells Claude to wait for the answer before walking any factors.